For the settings screen of a wedding-planning app, a designer has sketched a two-column table: which revision of the vendor-matching assistant, and when it was updated. The Java developer considered recording both values in the app's own database at every save.

The assistant is a Claude Managed Agents agent, and its version list supplies both columns. A version is one immutable state of the agent, created by an update that changes it. In the Java SDK, each entry in the list has `version()`, which identifies the version, and `updatedAt()`, which tells when it was updated.

```java
for (var version : client.beta().agents().versions().list(agent.id()).autoPager()) {
    System.out.println("Version " + version.version() + ": " + version.updatedAt());
}
```

The listing call sits under the `client.beta()` namespace and takes the agent ID, and `.autoPager()` lets the loop cover all versions. Each pass of the loop yields one row of the table.